**Changing the `/usage` period and applying its recommendations**

The plan breakdown in Claude Code's `/usage` screen can cover either 24 hours or 7 days. Press D for the shorter window and W for the longer one; the underlying actions are `settings:periodDay` and `settings:periodWeek`. When the footer of `/usage` offers a fix, pressing F passes the recommendations Claude Code is able to apply on to your session. That key runs `settings:fixUsage`, available from v2.1.305 onward. All three actions are rebound under the `Settings` context.